**Twelve photographed price lists, one spreadsheet**

Collecting figures from a dozen photos in one context is a data extraction task with multiple images, the situation where recent vision improvements are particularly strong. The same gains help a computer use agent read screenshots and UI elements more dependably. A video can be handled too, provided it is first split into frames. The models with these improved vision capabilities, compared with previous Claude models, are Claude Opus 4.5 and Claude Opus 4.6.